**Making a local MCP App server reachable for Claude**

A Model Context Protocol server running on a developer's own machine needs an internet-facing address before its MCP App (its interactive UI) can be tested in Claude. That requirement covers local development with both claude.ai and Claude Desktop, each of which can render MCP Apps. One way to meet it is a tunnel that forwards traffic to the local server, and `cloudflared` is an example of a tool that provides one.